**Code review flagged that I have two GUIDs called "client ID." Aren't they the same thing?**

*This is the Entra token request in our AKS pod, for calling the Claude API.*

They name different objects, and one cannot replace the other. `<APP_ID>` is the client ID of the app registration that represents the Claude API audience, so it says whom the token is addressed to. `AZURE_CLIENT_ID`, injected into the pod by the `azure-workload-identity` webhook, is the managed identity's client ID and says who is calling. In the request's form data (Python), each has its own field:

```python
"client_id": os.environ["AZURE_CLIENT_ID"],  # caller: managed identity
"scope": "api://<APP_ID>/.default",          # audience: app registration
```

A decoded v2.0 token shows the same split, with `<APP_ID>` in `aud` and the managed identity's client ID in `azp`.